**Q: Fast mode, lower effort, thinking off. Free speed on the Claude API, or is there a catch?**

There is a catch, and it is why these are classed as tradeoff levers. The group covers fast mode, effort, model choice, turning thinking off, and limits on the longest task. Each one buys seconds by spending something else: dollars, capability, or answers.

Because they carry an explicit price, they come last in the default testing order. Unless your requirements or a latency profile of the workload say otherwise, first try request and display settings (prompt caching, streaming, thinking display), then changes to the input, the agent loop and the output. When you reach the tradeoffs, use your eval, a fixed set of quality tests, to find out what the saved seconds cost you.